**Q: I picked `default` in Claude Code's `/model` menu and didn't get the model my plan normally comes with. Isn't `default` fixed per plan?**

The account-type default is only the baseline, and several things can replace it:

- **An organization default model.** If an admin on a Claude Enterprise plan has set one, `default` points to it instead. This needs Claude Code v2.1.196 or later, and the organization's choice must pass restriction checks before it is adopted.
- **`ANTHROPIC_DEFAULT_MODEL`.** Under certain conditions, `default` resolves to the model you set there.
- **The model recorded on your account.**
- **An enforced allowlist.** When managed settings enforce the `availableModels` list of permitted models, `default` can land on another model from that list.

An organization default appears in the picker's Default row labeled Org default.